`async_tools`, `vault_ids`, `resources` and `budget` each carry a restriction tied to the moment a Claude Managed Agents session is created:

- `async_tools` is create-only and is off when omitted.
- `vault_ids` is create-only, and update requests that set it are rejected.
- `resources` on the create call is the only route for memory stores, since `resources.add()` cannot attach them.
- `budget` can be changed or removed after creation but never added.

All four parameters are optional.